Diego's Claude Code slash command sets up a project once. A new teammate ran it twice by accident, and Diego wants a second run to do nothing unless someone intends to repeat it.

The plugin-dev plugin's command-development skill covers this in its marketplace-considerations reference as idempotency, meaning safe repeated execution. The pattern checks for a flag file, `.claude/operation-completed.flag`. If the file exists, the command prints the completion time stored inside it, explains how to re-run, and exits. Otherwise it does the work and writes the current date into the flag.

```markdown
if [ -f ".claude/operation-completed.flag" ]; then
  ℹ️  Operation already completed

  Completed at: $(cat .claude/operation-completed.flag)

  To re-run:
  1. Remove flag: rm .claude/operation-completed.flag
  2. Run command again

  Otherwise, no action needed.

  Exit.
fi

Performing operation...

[Safe, repeatable operation...]

Marking complete...
echo "$(date)" > .claude/operation-completed.flag
```

Repeating the setup on purpose takes one `rm` and another run.